For some organizations on Linked billing, Claude Managed Agents, Message Batches and billable code execution are unavailable outright. None of the three can be charged to a linked customer, which normally leaves the cost with you. The exception covers an organization that Anthropic has limited to billing customers in the Claude Platform OAuth beta: it has no access to these features, a point to settle before moving a customer who relies on them off their API key.